**Q: Besides using Claude through a vendor's coding assistant, our engineers call the Claude API directly. Should we budget several more weeks for a second Enterprise Frontier Safeguards review to cover those calls?**

No second review is needed. When Anthropic approves your company for Enterprise Frontier Safeguards (EFS, currently in beta) after you apply from a software vendor's link, that one approval reaches two kinds of traffic: requests that go through the vendor's product, and requests that your company sends to Anthropic itself.

What differs is the setup. For vendor traffic, the vendor connects your bucket and key and turns on EFS in its product, provided it supports EFS. For your own direct requests, follow the **Finish setup** steps on the main EFS apply page, "Apply for Enterprise Frontier Safeguards."